`deleteProject` and `deleteIssue` are the two DELETE entries in the endpoint map of the Canopy build plan, a specification for a JIRA-like app in the archived repository anthropics/riv2025-long-horizon-coding-agent-demo. Neither returns the deleted entity. Each declares its response with an inline Zod schema, `z.object({ success: z.boolean() })`, an object holding a single boolean field.

```typescript
deleteProject: { method: 'DELETE', path: '/projects/:id', response: z.object({ success: z.boolean() }) },
deleteIssue: { method: 'DELETE', path: '/issues/:id', response: z.object({ success: z.boolean() }) },
```